Do your agents count on a process staying alive while the sandbox is idle? On Kubernetes, upgrading self-hosted Claude Managed Agents past 0.15.0 shortens the time that such a process has. Unless you change a setting, about 5 minutes of idleness ends the sandbox and whatever runs in it. To restore the old default, edit each sandbox values file so that `sandbox.idleTimeout` is `30m`.